One difference between Anthropic's two Zero Data Retention (ZDR) arrangements is automated safety monitoring, the systems that search many requests for patterns of misuse. Enterprise Frontier Safeguards (EFS, in beta) includes it. The other arrangement has real-time safeguards and no such monitoring, and Anthropic stores no prompts or responses after returning the API response, apart from what legal compliance or combating misuse requires. That arrangement is called Legacy ZDR.